An illustrator puts his bird drawings on T-shirts through a print-on-demand service, and the text on his products is thin. He wants stronger wording for shoppers on Etsy, and he would rather not paste it into each product himself.

The `printify-listing` skill in the Create Listing for Etsy plugin, offered in the Claude marketplace, is made for this. For a Printify product, the skill writes an Etsy title, 13 tags and a description. It then puts them back on the product in Printify, so the illustrator's heron shirt ends up with the new text attached there. The skill is used when a seller works with Printify or print on demand and wants better listing text.